**Similarweb in the Claude marketplace**

Among the plugins in the Claude marketplace on claude.com is Similarweb, whose listing sums it up in one line: "Real time web, mobile app, and market data." The listing carries an "Add to Claude" link, which is how the plugin is added to Claude.

The listing presents the plugin as a way to research any website or app with Similarweb's market intelligence data. It names four activities. A user can analyze competitor traffic, uncover top keywords, explore audience demographics, and benchmark performance across industries. All four, the listing says, are done through simple prompts.

Four kinds of user are addressed by name: marketers, analysts, investors and strategists. For these people the listing claims that competitive questions become real-time answers, and that the insights arrive without switching tools. These statements are the listing's own description of the plugin.

Behind the prompts is a set of 22 tools. Every tool name starts with the prefix "get-", and the word after the prefix indicates the subject. Thirteen names begin with `get-websites-` and three with the singular `get-website-`, so sixteen of the 22 concern websites. The remaining six divide evenly: two begin with `get-pages-`, two with `get-segments-` and two with `get-app-`. Websites, pages, segments and apps are therefore the four subjects that the tool list covers.